**Q: I want to add a skill to my Claude Code plugin and ship a helper script with it. My understanding is that each skill gets its own folder and extras can live there. Is that how it works?**

That is how it works. Anthropic's plugin-structure skill says each skill lives in its own subdirectory of `skills/` with a `SKILL.md` file, and all `SKILL.md` files in skill subdirectories load automatically. The YAML frontmatter has `name`, `description` (when to use the skill) and `version`, and the instructions follow:

```markdown
---
name: Skill Name
description: When to use this skill
version: 1.0.0
---

Skill instructions and guidance...
```

A skill can include scripts, references, examples or assets in subdirectories. One example pairs `skills/api-testing/SKILL.md` with `skills/api-testing/scripts/test-runner.py` and `skills/api-testing/references/api-spec.md`.